**Test setup is failing on my Enterprise Frontier Safeguards bucket. Default encryption points to our KMS alias, which resolves to the right key, so that can't be it, right?**

It can. For customer-owned storage on Amazon S3 in Enterprise Frontier Safeguards (beta), the bucket's default encryption has to identify the KMS key by its key ARN. **Test setup**, the check in the Claude Console's **Connect storage** dialog, fails on each of the other forms:

* an alias name
* an alias ARN
* a bare key ID

An alias ARN still fails even though it's an ARN. Change the bucket's default encryption setting to the ARN of the key itself, then click **Test setup** again. The setup file from the dialog already names the key this way.